# Troubleshooting: can't create a Claude Code project, or it has no threads

Claude Code Projects are in public beta. A project is a conversation where Claude acts as coordinator and starts parallel worker sessions called threads. Classic projects, the earlier kind in claude.ai chat and Cowork, group conversations and reference files but have no threads.

**First, confirm your plan.** Creating a Claude Code project takes a Pro, Max, Ultra, or Team plan, or an Enterprise seat other than **Lite**.

**Symptom: "Page not found" on Pro, Max, or Ultra.**
You opened claude.ai/code/projects/browse in a browser and got this message instead of a **New project** or **New** button. Anthropic might not have turned Projects on for your account.

**Symptom: on Team or Enterprise, you see a New project button but aren't sure Projects are on.**
These plans need Projects turned on for the organization. A **New project** button on the **Projects** page in claude.ai chat or Cowork proves nothing, because the same button also creates classic projects. The reliable test is to open claude.ai/code/projects/browse in a browser, a page that also opens on Enterprise **Standard** and **Chat** seats. If no **New project** button appears there, ask an Owner.

**Symptom: you went through the New project dialog and ended up with a classic project.**
Some people see a **Project coordinator** toggle in the **New project** dialog. Turning it off creates a classic project rather than one that Claude coordinates. Whenever the toggle appears, leave it on.